# Prompt Review: A Freelancer's Request to Claude Duet

A freelancer drafted this prompt for Claude Duet, a proactive agent that can work toward goals while its user is away:

> Write this month's newsletter.

**Comment 1: it is a single task.** Claude Duet receives one step, and the freelancer remains responsible for starting and coordinating everything that follows. Given the big-picture goal, Claude Duet would know what success looks like and could help plan steps, catch problems early, or adjust when things change.

**Comment 2: the real goal is unstated.** His list also includes following up on leads and asking for referrals, and all three items are about finding new clients. He probably chose them because they fit his time and skills, and other tasks could reach the same goal differently. Since AI has different strengths, the prompt should start from the goal and let Claude Duet figure out the best route.

**Comment 3: priorities are missing.** Deadlines in connected apps are visible to Claude Duet. What matters most, and how he likes to communicate, only he knows.

The revision:

> Help me find new clients, because my largest contract ends soon. Draft a plan for me to review. Existing leads are urgent because they're closest to signing, and the newsletter can wait. Keep your updates short.

This version shares intent: the result and why it matters. Three habits remain for afterward. He should review the plan first and then compare results with the goal, tell Claude Duet when his objective or priorities change, and give feedback on what was good, what to change next time, and why.